**Thinking blocks in the tool-use loop**

The tool-use loop on the Claude API is the cycle in which Claude requests a tool, the application runs it, and the conversation continues. Thinking, Claude's reasoning before it responds, works inside that loop. The application's part is to return the thinking blocks to Claude on each pass, with every assistant turn exactly as it arrived and any `redacted_thinking` blocks included. Editing a block, reordering it, or dropping it from a run of blocks brings a 400 `invalid_request_error` saying the blocks "cannot be modified." That message mentions the `latest` assistant message, yet the altered block can sit in any assistant turn.